**Why is the editor tool named after `str_replace`?**

*New here. The name `str_replace_based_edit_tool` seems oddly specific for something that views and creates files too. Was it always called that, and did the rename cut features?*

The tool's name changed with `text_editor_20250429`, dated April 29, 2025, which was the text editor tool release for Claude 4. That version updated the name to reflect the tool's `str_replace`-based architecture. `str_replace` is the command that swaps an exactly matching piece of text in a file for new text.

One feature went away in the same release: the `undo_edit` command. All other capabilities were maintained, so `view`, `create`, `str_replace` and `insert` carried over. The name describes the design and does not limit the tool to replacements.